**CQL functions in Confluence**

Functions in Confluence Query Language (CQL) supply values such as the current user, the current time or the start of a period. `now()` also has a relative form that takes an offset string, as in `now("-7d")`. The API reference in the confluence plugin of Anthropic's claude-tag-plugins repository lists the functions below, following `endOfDay()` with "etc."

```
currentUser()  now()  now("-7d")
startOfDay()  startOfWeek()  startOfMonth()  startOfYear()  endOfDay()
currentContent()  currentSpace()  favouriteSpaces()
recentlyViewedContent(limit, offset)  recentlyViewedSpaces(limit)
```